The API keys page of the Claude Console, at `platform.claude.com/keys/api-keys`, is where a Developer API key (the secret that lets code call the Claude API) gets made. Reach it by signing in at platform.claude.com, or by creating an account first if you have none. On the page, click **Create key**. One prerequisite applies: the role you hold must allow you to create keys.